A portfolio manager at a drug company receives a table of designed binders and sorts it by prediction score. She assumes that the top row grips its target most tightly, and she asks why the columns on charge and hydrophobic surface carry no green or red marks.

The limits language of the binder-gauntlet skill (anthropics/life-sciences repository) addresses both points. It says that confidence filters, meaning cut-offs on a structure predictor's confidence scores such as ipTM or ipSAE, raise lab hit rates for designed binders but do not predict affinity. Her sorted column is therefore not a ranking of binding strength. It also says that developability descriptors, such as charge, hydrophobic patches and chemical liabilities, are shown against references, not as pass/fail. The skill tells Claude to use this language, from `references/honest-limits.md`, verbatim or close to it in the validation dossier.